**Why the Console key is the wrong credential on a cloud platform**

The company behind a hotel-booking chatbot buys its Claude access through a cloud provider. A new hire follows a tutorial, generates a key in the Claude Console for the worker machine, and cannot get the worker to authenticate.

For Claude Managed Agents self-hosted sandboxes (beta), credentials depend on how you reach the service. On Claude Platform on AWS or Claude Models on Google Cloud (Anthropic managed), the worker, which is the process on your infrastructure that runs the agent's tool calls, authenticates with that cloud platform's credentials. Environment keys from the Claude Console don't work on either platform.

The same switch applies to the developer's laptop. Calls made from there, such as creating sessions or reading queue stats, use the cloud platform's credentials in place of a Claude API key.